`CLAUDE_ENV_FILE`, the file path where a Claude Code SessionStart hook persists variables for later shell commands, can receive every environment change that setup commands make. The hook records the exported variables before and after the setup, then appends the difference with `comm -13`:

```bash
#!/bin/bash

ENV_BEFORE=$(export -p | sort)

source ~/.nvm/nvm.sh
nvm use 20

if [ -n "$CLAUDE_ENV_FILE" ]; then
  ENV_AFTER=$(export -p | sort)
  comm -13 <(echo "$ENV_BEFORE") <(echo "$ENV_AFTER") >> "$CLAUDE_ENV_FILE"
fi

exit 0
```